Priyanka, an indie game developer, reasons that her Discord bot is safe enough already. People can only DM it if they share a server with it, so she doesn't see why she should restrict senders any further.

The `/discord:configure` skill in the Discord plugin from Anthropic's `claude-plugins-official` repository acknowledges her point. It notes that Discord already gates reach through the shared-server requirement and the Public Bot toggle. It also says that this is not a substitute for locking the allowlist, the defined list of people permitted to reach Claude Code through the bot.

So the skill still has Claude make the lockdown offer. Once everyone Priyanka wants is on the list, the switch away from the temporary `pairing` policy is:

```
/discord:access policy allowlist
```